**Worked example: workshop slides from a page of notes with Cue — Beyond Slides**

Suppose a trainer has written notes for a workshop and wants slides for the session. The trainer uses Cue — Beyond Slides, a plugin from the Claude marketplace whose listing says that it turns notes into workshop slides, as well as into pitch decks and animated presentations.

*The request.* The trainer gives Claude the notes and asks for workshop slides with a private preview. This matches one of the listed uses of cue-decks, a component of the plugin: a presentation built from notes with a private preview. The job of cue-decks is to create and revise presentations and documents in cue.

*The preview.* The trainer opens the private preview and reads through the slides before the workshop.

*The revision.* One part of the deck needs rewording, so the trainer returns to Claude and asks for the change. Revising in Claude is the middle step of the workflow that the listing describes, and cue-decks covers revision as well as creation.

*The session.* On the day, the trainer presents the slides with cue, which is the last of the three steps: preview, revise, present.

If the trainer wanted something for paper rather than slides, the same plugin would still apply. Cue — Beyond Slides supports print-ready documents, and cue-decks creates and revises those in cue too.